`API_TIMEOUT_MS` tells Claude Code how many milliseconds each API request attempt has to receive its response headers. The default is 600000 (10 minutes), and the largest accepted value is 2147483647. After the headers arrive, the variable places no limit on how long a streaming response runs. Raise it when requests time out on a slow network or when you route through a proxy.

```bash
export API_TIMEOUT_MS="1200000"
claude
```